**Q: Do I have to export my ledger and upload it every time I want Claude to look at our numbers?**

No. Add a connector, which gives Claude access to a tool your finance team already uses, such as your ledger. Claude then looks up the figures it needs without anyone exporting and uploading files first. Inside each connected tool, Claude acts through your own account, so it has the same access you do there. For setup order, connect the ledger first, and after that connect wherever your workbooks and templates are stored.